Cleaning up before quarter close, a DeFi protocol's finance lead wants a list of rules that no longer do anything, including one that stopped catching new activity.

The tres-rollup-review skill in the TRES Finance plugin for Claude Code sets a two-part test for an existing rollup rule. The rule is ineffective only if it has produced almost nothing and also matches almost nothing now. A rule with many past rollups and few current matches does not qualify. When a filter looks stale, for example a `methodId` that no longer matches new transactions, the skill tells Claude to say exactly that and to give the produced-versus-current numbers, rather than calling the rule "useless". The finance lead learns which filter has gone out of date and sees both counts.